To keep members of a Claude Enterprise organization from asking for a directory connector, an owner can decline the connector with a block in claude.ai. An integration using the beta Connectors API has two more routes: denying the Connector Request with `block`, or calling the Set Connector Request Block endpoint. All three routes produce a Connector Request Block, and time alone never lifts it, since blocks have no expiry.